A maintainer of a plugin marketplace is copying a safety check from another repository into her CI. She is tempted to reference its main branch so that she always gets the newest code.

The check is `scan-plugins`, a GitHub Action in anthropics/claude-plugins-community that runs a Claude-based policy review of changed external marketplace entries. Its README rules out her shortcut: "Always pin to a commit SHA, never `@main`." The repository's overview of its CI actions states the same requirement, that consumers MUST pin `uses:` to a commit SHA.

She writes the step this way and puts a real commit SHA where the placeholder stands:

```yaml
      - uses: anthropics/claude-plugins-community/.github/actions/scan-plugins@<PINNED-SHA>
```

For guidance on SHA pinning, the README points to `validate-plugins/RELEASING.md`, which sits beside the action under `.github/actions`.